**Four misconceptions about streaming Claude responses**

**"Streaming is limited to certain Claude models or to Anthropic's own API."** All Claude models can stream through the Messages API. Besides the Claude API, the supported platforms are Microsoft Foundry, Amazon Bedrock, Claude Platform on AWS, and both the Anthropic managed and Google managed versions of Claude Models on Google Cloud.

**"Every endpoint sends plain server-sent events."** Setting `"stream": true` on a Messages API request streams the response as server-sent events, but one endpoint carries a caveat. On Amazon Bedrock's `bedrock-runtime` endpoint, streaming is available for all models, yet what it streams is not plain server-sent events.

**"Reaching `max_tokens` means the response has to be generated again from the start."** Resumable Messages, a beta feature, changes this for requests that enable it. When such a stream reaches `max_tokens` or the server timeout, it ends with a stop reason. If its `message_delta` event includes a resumption token, the stream can be resumed. Two conditions limit this: the token has to be present, and the server timeout can sometimes end in a `timeout_error` instead of a stop reason.

**"Once streaming is on, tool call latency cannot be reduced further."** Claude Platform has a separate feature for this, called fine-grained tool streaming. It sends the JSON input of a tool call without server-side buffering, which lowers latency. A developer whose application waits on tool inputs, such as a coding assistant that passes long file contents to a tool, should evaluate it alongside ordinary message streaming.